A developer at a language school has a working Zoom app that uses the older three-part permissions. He now needs one feature, creating invite links, for which he has found a newer four-part permission, and he fears he must rewrite the whole list.

He does not have to. The Zoom plugin's OAuth skill, in Anthropic's knowledge-work-plugins repository, says an app can request both Classic scopes (the older, broader format) and Granular scopes (the newer, more specific format) together. Its example puts them in one space-separated value:

```
scope=meeting:read user:write:admin meeting:write:invite_links:admin
```

Here `meeting:read` and `user:write:admin` are Classic, viewing the user's own meetings and managing account users. `meeting:write:invite_links:admin` is Granular and creates invite links for the account. He can keep his existing Classic scopes and add the Granular one beside them.